A user's email address can appear in the Prometheus metrics of a Claude Code self-hosted runner, the process running cloud sessions on your machines in the Team and Enterprise public beta. This happens after the runner locks to that user and a session token containing an `act.email` claim is issued; runners locked to a Claude Tag agent lack the series because their tokens have no such claim. Where many people can read the metrics store, hash or remove the `email` label during scraping, for instance through `metric_relabel_configs`. The series is `claude_code_self_hosted_runner_locked_account{email}`.